Spiral by Every uses multiagent orchestration and outcomes in Claude Managed Agents to power the writing agent behind its API and CLI, as Anthropic described on May 19, 2026. The lead agent runs on Haiku. It fields incoming requests, poses quick follow-up questions when needed, and then delegates the drafting to subagents running on Opus. When a user asks for multiple drafts, those subagents run in parallel.